**Questions and answers: why a tool did or didn't prompt in Claude Desktop on 3P**

These answers concern `toolPolicy`, the per-tool approval setting on a `managedMcpServers` entry.

**I set a tool to `"allow"`. Why does a Code session still prompt for it?**
The value removes the prompt in tasks. It does not pre-approve the tool in local Code sessions or Code sessions on an SSH host.

**Why does an irreversible action on a built-in server still prompt in a task?**
Some of those actions run unprompted only when `"allow"` appears under the tool's exact name.

**A GitHub action that can't be undone ran with no prompt and no exact-name entry. Is that expected?**
It is, if the task ran in Auto mode on Claude Desktop 19.39161.1 or later. In that case the safety classifier decides on GitHub's irreversible actions, and nothing is shown for the user to approve.

**Why was a call to an allowed tool stopped?**
In Auto mode in the Claude tab, the classifier reviews calls to `"allow"` tools and can block them. That review is absent in a task or scheduled run that Claude Desktop has switched to Manual, for instance because the task's model lacks Auto mode support. The `"allow"` entry still takes effect there.

**A plugin used a tool without any prompt or review. How?**
The call may have come from a mod, code that a plugin runs inside Claude Code. Prompts and classifier review cover only Claude's calls, so a mod can reach a tool that has `"allow"` or no entry without approval. Setting the tool to `"ask"` or `"blocked"` stops it.